**Claude Code managed settings for RBAC groups in the Anthropic Go SDK**

The Anthropic Go SDK (anthropic-sdk-go) exposes two beta services for Claude Code managed settings that relate to RBAC (role-based access control) groups. One works on individual groups by ID. The other works on a single default resource.

The per-group service is `client.Beta.Organization.ClaudeCode.ManagedSettings.RBACGroups`. Its methods are `Get`, `List`, `Delete` and `Set`, four in total, and it offers neither `New` nor `Update`. Writing goes through `Set`, which takes a context, an `rbacGroupID` string and an `anthropic.BetaOrganizationClaudeCodeManagedSettingRBACGroupSetParams` value. It sends POST /v1/organizations/claude_code/managed_settings/rbac_groups/{rbac_group_id} and returns `*anthropic.BetaClaudeCodeRBACGroupManagedSettings`.

Reading comes in two shapes. `Get(ctx, rbacGroupID, query)`, with a query of type `anthropic.BetaOrganizationClaudeCodeManagedSettingRBACGroupGetParams`, sends GET to that same per-group path and returns the same type as `Set`. `List(ctx, params)` takes `anthropic.BetaOrganizationClaudeCodeManagedSettingRBACGroupListParams`, sends GET /v1/organizations/claude_code/managed_settings/rbac_groups, and returns `*pagination.PageCursor[anthropic.BetaClaudeCodeRBACGroupManagedSettingsSummary]`. The element type there is a summary type, distinct from the one `Get` returns.

The sibling service, `client.Beta.Organization.ClaudeCode.ManagedSettings.RBACGroupDefault`, is smaller. It has two methods, and neither accepts an ID:

| Method | Params type | HTTP call |
|---|---|---|
| `Get(ctx, query)` | `anthropic.BetaOrganizationClaudeCodeManagedSettingRBACGroupDefaultGetParams` | GET /v1/organizations/claude_code/managed_settings/rbac_group_default |
| `Update(ctx, params)` | `anthropic.BetaOrganizationClaudeCodeManagedSettingRBACGroupDefaultUpdateParams` | POST /v1/organizations/claude_code/managed_settings/rbac_group_default |

Both return `*anthropic.BetaClaudeCodeRBACGroupDefaultManagedSettings`. The write method is therefore named differently in the two services: `Set` for a specific group and `Update` for the default.